**Claude Desktop v20.12914.0: bundled Claude Code and the Windows 10 blue screen workaround**

Claude Desktop v20.12914.0 was released on 2026-12-31 and bundled Claude Code version 2.1.358. It also added a workaround for some Windows 10 computers that suffered repeated blue screens. After 2 blue screens with the stop code PAGE FAULT IN NONPAGED AREA within an hour, the app started in another way for 90 days, which may avoid a known cause. The workaround came with a cost: the terminal in the Code tab and `!` commands did not work during those 90 days.